HighQ is a plugin on the Claude marketplace, listed under the tagline "Securely search your HighQ matter data". It connects Claude to the matters that a team already manages in HighQ. The listing gives its purpose as incorporating legal matter context directly into Claude workflows, drawing on data held in HighQ files, folders and iSheets.